**I've had a Claude Code session with Chrome running all afternoon. I stepped away for lunch, came back, and now none of the browser stuff works. Do I have to kill the session and start over?**

Usually not. When Claude Code's Chrome browser tools quit working after a stretch of inactivity, you can reconnect from inside the session you already have. Type this at the Claude Code prompt:

```text
/chrome
```

In the menu that opens, select "Reconnect extension". If the tools still don't come back, check your version with `claude --version`: releases before v2.1.290 didn't restart a failed connection through that option, and updating Claude Code is the fix there.